With no interactive chat to scroll back through, a headless eval hill-climb of a Claude app might seem to leave nothing to read. The per-round status table is on disk, though, and it lets a user or a resumed session grasp where things stand in a single screen, as long as it has been kept up to date. Those who have the full viewer find it in the NARRATIVE panel; otherwise, in `/claude-api hillclimb`, the file to open is `narrative.md`, where the table comes first.